**`~/.claude/teams/` and `~/.claude/tasks/` in Claude Code**

These directories hold local data for agent teams, the experimental feature enabled with `CLAUDE_CODE_EXPERIMENTAL_AGENT_TEAMS=1`. The team name is `session-` followed by the first eight characters of the session ID.

```text
~/.claude/teams/{team-name}/config.json
~/.claude/tasks/{team-name}/
```

The first path is the team config, and Claude Code removes its directory when the session of the lead (the main session) exits normally. The second is the task list, which stays on disk after the session ends. Set `cleanupPeriodDays` to change how long Claude Code keeps the task list directory.